Late on a Friday, a developer at a seed supplier tries a settings edit on the link between Claude and the inventory tools. The new proxy never logs `mcp-proxy listening`. She removes the new containers, sees that the old ones still answer, and considers fixing the typo on Monday.

Waiting is risky. She was using the no-gap method for a Claude Enterprise MCP tunnel on a single Docker Compose host, which starts a second Compose project from the same deployment directory as the first. The first project reads those same files when it restarts, so a restart over the weekend would load the faulty edit in `config/`.

After a failed proxy, tunnel client, or tool-call check, she does two things. She removes the new project with `docker compose -p "${NEW:?}" down`, where `NEW` holds its name, and she undoes or corrects the edit immediately.